# Questions and answers on the variance-analysis skill

**What is the skill for?**
It belongs to the finance plugin in Anthropic's anthropics/knowledge-work-plugins repository and decomposes financial variances into drivers, with narrative explanations and waterfall analysis. Its stated uses are budget vs. actual, period-over-period changes, revenue or expense variances, and commentary for leadership. The argument hint reads `<line item> <period> vs <comparison>`.

**How does it isolate mix from price and volume?**
A three-way decomposition does this. The volume effect is (Actual Volume - Budget Volume) x Budget Price x Budget Mix. The price effect is (Actual Price - Budget Price) x Budget Volume x Actual Mix. The mix effect is Budget Price x Budget Volume x (Actual Mix - Budget Mix).

**Payroll came in off budget. What are the possible drivers?**
The skill names five. Headcount variance multiplies the headcount gap by budget average compensation. Rate variance multiplies the gap in average compensation by budget headcount. Mix variance reflects level or department shifts, and timing variance reflects hiring earlier or later than planned. Attrition impact covers savings from unplanned departures, partially offset by the cost of backfills.

**Several variances are over threshold. Which comes first?**
The largest absolute dollar variance leads, because it has the biggest P&L impact. The largest percentage variance is second, as it may signal a process issue or error. After those come variances running in an unexpected direction, then new variances on items that had been on track, and finally cumulative or trending variances that grow each period.